**Exactly where does Claude Haiku 5.5 get more expensive?**

*I've seen both $0.10 and $0.50 listed as the input price for Claude Haiku 5.5. Which is right? And if there's a cutoff, which side does a prompt of exactly 100,000 tokens fall on?*

Both are right, and prompt length decides which one you pay.

| Prompt length | Per million input tokens | Per million output tokens |
| --- | --- | --- |
| At or under 100,000 tokens | $0.10 USD | $0.50 USD |
| Over 100,000 tokens (long-prompt prices) | $0.50 USD | $2.50 USD |

A prompt of exactly 100,000 tokens gets the lower rates. Notice that the output price rises too once the prompt is over the limit. To learn which row a given legal document falls in, use token counting with the `claude-haiku-5-5` model.